Lena runs a small catering business and is moving from another AI assistant to Claude. She has already pulled her saved context out as a long block of chat text, but she is about to close the old account and wants something she can keep in a folder.

During the first step of Claude's memory import, exporting memory from the current AI service, she can also ask that service to export the memory as a Markdown file, a plain-text format. This depends on the old service supporting file generation. The file gives her a copy for her records.

The import itself uses pasted text: she puts the exported memory into the text box in Claude's import flow, on the web or Claude Desktop, and clicks "Add to memory." Memory imports are experimental, and Claude may not always incorporate imported memories successfully.